**`CLAUDE_CODE_TOOL_MEMORY_CGROUP_EXCLUDE` in Claude Code**

`CLAUDE_CODE_TOOL_MEMORY_CGROUP_EXCLUDE` names the kinds of processes that Claude Code excludes from the tool memory cap, the limit whose size is set with `CLAUDE_CODE_TOOL_MEMORY_LIMIT`. It works on Linux and WSL and requires v2.1.246 or later. The value is a comma-separated list of kinds, such as `mcp` or `lsp`. Two special values exist: `none` caps every kind, and `all-new` caps only Bash, PowerShell, and Monitor tool commands. Those three command types remain under the cap regardless of what the list contains.

```bash
export CLAUDE_CODE_TOOL_MEMORY_LIMIT="4G"
export CLAUDE_CODE_TOOL_MEMORY_CGROUP_EXCLUDE="mcp,lsp"
claude
```